**`thread_unsupported_request`: cause and fix**

The 400 code `thread_unsupported_request` covers requests that combine a message thread (beta, Claude Messages API) with a feature or an organization setting that threads can't handle. Drop the feature from the request, or omit `thread` and send the full conversation. Most unsupported thread requests get this code, though not all: some 400 errors on requests with `thread` have no `error_code`, such as a continue request that includes `system` or `tools`. When a request hits several unsupported conditions at once, the error names just one of them.